**`data` and `next_page` in the List Vaults response**

The response of List Vaults (`GET /v1/vaults`), a beta endpoint of the Claude API, has two fields. `data` is an array of `BetaManagedAgentsVault` objects and holds the vaults on the current page. `next_page` is a string that serves as the pagination token for the following page, and it is null when no more results remain.

```json
{
  "data": [
    {
      "id": "vlt_011CZkZDLs7fYzm1hXNPeRjv",
      "archived_at": null,
      "created_at": "2026-03-15T10:00:00Z",
      "display_name": "Example vault",
      "metadata": {
        "environment": "production"
      },
      "type": "vault",
      "updated_at": "2026-03-15T10:00:00Z"
    }
  ],
  "next_page": "page_MjAyNS0wNS0xNFQwMDowMDowMFo="
}
```